**I assumed Claude Tag only speaks when someone types @Claude. Do all our requesters have to learn to tag it?**

They don't, as long as proactive replies are on. Proactive replies let Claude Tag respond to messages that do not mention it. In an IT help channel where Claude has been given the job of handling requests, it replies to each new request in that request's own thread, with no tag needed. Someone can post a question the way they normally would and get Claude's answer, or its follow-up question, in the thread. Tagging becomes necessary if the channel's Respond automatically setting is turned off, which makes Claude mention-only there.